Level 1 in Anthropic's asset-comps skill (anthropics/life-sciences repository) marks direct threats to the subject asset, the drug being analyzed, and these are researched exhaustively. It covers still-active same-target programs at any stage, target-specific standard of care (marketed competitors with the same mechanism), Phase III programs and programs under regulatory review in the indication, and same target or mechanism class programs ahead of the subject asset. Approved drugs in current use that a patient could get instead also qualify, whatever their mechanism. Approved biosimilars and generics count with their originator. Older generics usually tried first are excluded unless they share the subject's target or mechanism.